On startup, a Java kiosk app in a climbing gym asks Claude for a route of the day, and only afterwards initializes its monitoring. The developer wants that opening request traced along with all the later ones.

Order matters here. For tracing the Anthropic Java SDK through a global OpenTelemetry setup, the tracer provider, which holds the processors that handle recorded spans, has to be registered before the first call that should be traced. Registration ends with `.buildAndRegisterGlobal()`.

```java
var tracerProvider = SdkTracerProvider.builder()
    .addSpanProcessor(SimpleSpanProcessor.create(LoggingSpanExporter.create()))
    .build();
OpenTelemetrySdk.builder()
    .setTracerProvider(tracerProvider)
    .setPropagators(ContextPropagators.create(W3CTraceContextPropagator.getInstance()))
    .buildAndRegisterGlobal();

var client = AnthropicOkHttpClient.fromEnv();
// ... make calls ...
```

The client in this setup is a plain `AnthropicOkHttpClient.fromEnv()`, with no tracer provider passed to it. Moving this block ahead of the route-of-the-day request is the fix for the kiosk.